Some identity management questions depend on which identity provider (IdP) a team uses, and the Claude Help Center answers them with provider-specific articles split by purpose. A team that is configuring its provider will find 5 articles in the sub-collection "Setup by identity provider". For problems to diagnose, another 5 articles are gathered in "Troubleshooting by identity provider". Both belong to the collection "Identity management (SSO, JIT, SCIM)".